**The session object returned by `POST /v1/sessions`**

`BetaManagedAgentsSession` is the object that Create Session returns in the beta Claude API. It represents a Managed Agents session and includes `type: "session"`, an `id` string and an `agent` field. That field is the resolved agent definition, a snapshot of the agent at session creation time. Within it, `execution_identity` is the execution principal snapshotted from the agent. It is always present, and when runs carry no customer-named principal its value is:

```json
{"type": "service_account"}
```